Halfway through generating practice exams, a tutoring startup notices that the job is larger than planned and tries to attach a spending limit to the session already in progress. Claude Managed Agents doesn't allow that: `budget` must be set when the session is created and can't be added later. Its amount is in cents, so "500" is $5.

For the next session, the team should know what the limit does with async tools on (`async_tools={"type": "enabled"}`), where the agent runs scripts that make tool calls while other work continues. At the budget, new calls don't run. Scripts that are already open can continue along with their open calls, and a call that you allow still runs. The list cost can therefore pass the cap, so a team with a hard ceiling shouldn't treat the `budget` figure as the most a session can cost.